**Q: I'm new to marketing at an advisory firm and keep hearing "that's an advertisement." How does the Claude for Financial Advisors checklist define the word?**

The SEC compliance checklist in Anthropic's Claude for Financial Advisors plugin applies the definition in Rule 206(4)-1, the SEC's Marketing Rule, as of July 2026. Its first test covers a direct or indirect communication that goes to more than one person and either offers advisory services to prospective clients or private fund investors, or offers new or additional advisory services to current clients or private fund investors.

Any compensated testimonial or endorsement is also an advertisement, whether the compensation is cash or non-cash. A separate test handles communications that include hypothetical performance, which can qualify even with a single recipient.